**`retry-after` on a Compliance API 429**

`retry-after` is the header on a Claude Compliance API 429 response that gives the number of seconds to wait before the next request. Its value might include a small safety margin beyond the timestamp in `anthropic-ratelimit-requests-reset`, and `retry-after` is the one to honor. Wait that long, then retry. If the header is missing, for example because an intermediary stripped it, fall back to exponential backoff: begin at 1 second and double up to 60 seconds.